**Three keywords and two schemes: what a browser use `url` may hold**

Returning to the previous page, going forward again or refreshing all travel through the same input as an ordinary address: the words `"back"`, `"forward"` and `"reload"` are sent as the `url`. Real addresses must be `http` or `https`. One given as `example.com`, with no scheme, is read as `https://example.com`, while `data:` or `chrome:` and every other scheme earn an error result from your application's executor. All of this is the job of `navigate`, the one member of Claude's browser use tool (`browser_toolset_20260801`) covering page loads and history.